`event.id` is a field on Zoom Smart Embed events that can be used for deduplication and idempotency, according to the Smart Embed Event Contract in the phone skill of the partner-built Zoom plugin for Claude. Deduplication means recognizing an event that has already been seen. Idempotency means that handling the same event again does not repeat its effect.